**Q: I'm writing a custom command for Claude Code. To grab the first individual argument by index I write `$ARGUMENTS.0`, correct?**

That was the older syntax. Claude Code 2.1.19 changed indexed arguments from the dot form to a bracket form, and the same release added a shorthand for accessing individual arguments in custom commands:

```
$ARGUMENTS.0     (before 2.1.19)
$ARGUMENTS[0]    (bracket syntax, introduced in 2.1.19)
$0, $1, ...      (shorthand, added in 2.1.19)
```

So the dot form `$ARGUMENTS.0` was replaced by `$ARGUMENTS[0]` in version 2.1.19. If you want less typing, the numbered shorthand `$0`, `$1` and so on also refers to individual arguments.